A used-car marketplace has Claude flag listings that hide accident damage. One pass rate can't show whether it misses bad listings or wrongly flags good ones, so the developer wants three scores side by side.

The `/claude-api build-eval` layout supports several quality metrics through two pieces that must match. First, the metric ids and their labels are declared under `metrics` in `.claude/hillclimb/<flow>/_state.json`, which tells the report what columns to draw. Second, the runner (the script that runs and grades each case) writes `grade` as a dict keyed by metric id on every row of `results.jsonl`:

```json
{"grade": {"precision": 1.0, "recall": 1.0, "specificity": 0.0}}
```

Every declared id needs a value on every case's `grade`. The report's adapter reads per-case scores from `grade` alone, so a bare bool or number there renders as dashes in all three columns.